**Prompt review: asking Claude Cowork for a competitor comparison**

A product marketer submitted this draft prompt, along with the competitor's files:

```text
Compare our features with Acme's.
```

**It asks for no verdict.** Nothing here makes Claude take a side, so a neutral feature dump would satisfy the request. Wording such as "where we win, where they win, and where it's a draw" forces a position on every row.

**It names no output.** Sales needs two things, and the prompt should list both: a PowerPoint deck to present, and an Excel matrix to filter when a prospect raises one specific feature.

**It leaves out your positioning doc.** Supply that document, and the "where we win" rows come out in your language and not in the competitor's framing.

**It doesn't say what to compare against.** Point Claude at the competitor's public materials. Prospects see pricing pages and datasheets themselves, so a deck built on them stays defensible in front of a customer.

The revised prompt fixes all four points:

```text
Here's the competitor's site, pricing page, and recent announcements, plus our positioning doc. Build a structured comparison: where we win, where they win, and where it's a draw. Output a PowerPoint deck for sales and an Excel workbook with the feature-by-feature matrix.
```

**One further improvement: name the buyer.** Adding "for an enterprise security buyer" or "for a mid-market ops lead" moves the win/lose framing toward what that particular buyer cares about.